# Reading the compatibility rules from the destination model's side

When choosing a model to take over a conversation, ask whose reasoning it can inherit. Under preserved thinking, a Claude model can use only some of the thinking blocks (reasoning from earlier turns) that your code sends back. The API drops an unreadable block for that request, without an error and without billing it.

One rule covers all destinations: every Claude model reads blocks from Claude Opus 4.8, Claude Sonnet 5, Claude Haiku 4.5, and earlier Opus, Sonnet, and Haiku models. The reverse does not hold, because those earlier models read only each other. Beyond that shared base, each newer destination reads the following:

| Destination | Also reads blocks from |
| --- | --- |
| Fable 5.2, Mythos 5.2 | Fable and Mythos 5.2, 5.1, and 5; Opus 5.5, Opus 5, Sonnet 5.5, Haiku 5.5 |
| Fable 5.1, Mythos 5.1 | Fable and Mythos 5.1 and 5; Opus 5.5, Opus 5 |
| Opus 5.6 | Fable 5.2, Mythos 5.2, Opus 5.6, Opus 5.5, Opus 5, Sonnet 5.6, Sonnet 5.5, Haiku 5.5 |
| Opus 5.5 | Opus 5.5, Opus 5, Sonnet 5.5, Haiku 5.5 |
| Sonnet 5.6 | Opus 5.5, Opus 5, Sonnet 5.6, Sonnet 5.5, Haiku 5.5 |
| Sonnet 5.5 | Sonnet 5.5, Haiku 5.5 |
| Haiku 5.5 | Haiku 5.5 |

Several gaps stand out. No Fable or Mythos model reads Claude Opus 5.6 or Claude Sonnet 5.6. Claude Opus 5.6 is the only reader of its own blocks, and the only other reader of Sonnet 5.6's. It accepts reasoning from Claude Fable 5.2 and Claude Mythos 5.2, yet not from Fable 5.1, Mythos 5.1, Fable 5, or Mythos 5. Claude Fable 5.1 and Claude Mythos 5.1 cannot use blocks from Sonnet 5.5 or Haiku 5.5, nor from their own 5.2 successors.